**Decision Guide: Which Acme Rules Apply to This Document?**

REFERENCE.md, the sample brand reference for the fictional Acme Corporation in the applying-brand-guidelines skill (part of Anthropic's claude-cookbooks repository), varies some rules by department and by region. Three questions identify the right ones.

**Which department is producing it?**

- *Finance:* Numbers in tables are always aligned to the right. A negative value appears in parentheses, such as ($1,234), and the document cites its data sources.
- *Marketing:* This department can draw on the full secondary color palette and may include approved imagery. Guidelines specific to social media are followed when they apply.
- *Legal:* Sections are numbered 1.0, 1.1, 1.2 and so on, and document control information is included. A "Confidential" watermark is applied when needed.

**Which regional format does it use?**

Dates take one of three forms. The US form is Month DD, YYYY, giving January 15, 2025. The UK form is DD Month YYYY, giving 15 January 2025. The ISO form is YYYY-MM-DD, giving 2025-01-15.

Amounts depend on the currency. US dollars are displayed as $1,234.56 and British pounds as £1,234.56, both with a comma for thousands and a period before the decimals. Euros reverse the two separators: €1.234,56.

**Does the document need something the rules do not allow?**

An exception is requested from the brand team, and the request includes a business justification. For questions, the sample lists the brand team's email address as brand@acmecorp.example and its Slack channel as #brand-guidelines.